Getting to know an unfamiliar codebase goes better when Claude Code describes the frameworks and patterns it meets along the way; the Explanatory output style does that. If you would rather be coached through each change, pick Learning. And if you want Claude to sound different, build a custom style. All of these are output styles, chosen through the `/config` command.